While testing whether the provider reviews Auto mode actions, a systems administrator at a publishing house hits two confusing instructions. One is about a setting called **Server-side Auto mode checks**, and the results table tells her to check a gateway. Her company runs Claude Desktop on 3P with Amazon Bedrock Mantle and has nothing that it calls a gateway.

Both need translating for Mantle. The **Server-side Auto mode checks** setting has no effect with the Bedrock Mantle provider, so she skips every instruction that mentions it in the **Test Auto mode checks on one device** procedure.

Where the results table says to check a gateway, she checks the proxy that was set with a base URL key, such as `inferenceBedrockBaseUrl`, if the company uses one. The test passes when the diagnostic report shows a `verdict` line and no `no_verdict` line.